**Limiting where the MCP Tunnels pod can send traffic**

Operators running MCP Tunnels, which is in private beta, on Kubernetes can confine the tunnel pod's egress with a network-level policy. The step is optional and requires a CNI that supports NetworkPolicy. You do not need to write rules for the connection from cloudflared (Cloudflare's tunnel agent) to Cloudflare's edge, since the chart's policy includes them. What you supply is the list of upstream MCP servers, given as CIDR ranges or pod label selectors under `networkPolicy.mcpServers`. The switch that turns the policy on is `networkPolicy.enabled: true` in the Helm values file.